**What success looks like in the bucket**

Test calls for a travel-itinerary product's first approved agency all returned normal answers, and the release manager wants to open real traffic immediately. The developer is unsure whether good answers show that the storage side is working.

For Enterprise Frontier Safeguards (EFS) on Claude Platform, when the platform holds the bucket, the signal is found in the bucket. After test requests go through the workspace with EFS on, carrying the agency's user profile ID, the setup works once new objects show up under `slab/` or `safeguards-data/slab/`. From the first new object, the team waits 10 minutes before sending real traffic.

If nothing appears, there are checks to follow for an Amazon S3 bucket and for a Cloud Storage bucket. This test is replaced by another when a different workspace already sends data to the bucket or when the customer holds its own bucket.